With a Compliance Access Key stored in an environment variable, one cURL command retrieves the settings enforced on a linked organization:

```bash
curl --fail-with-body -sS \
  "https://api.anthropic.com/v1/compliance/organizations/91012d09-e48b-438e-a489-1bebfd8fa6f9/settings" \
  -H "x-api-key: $ANTHROPIC_COMPLIANCE_ACCESS_KEY" \
  -H "anthropic-version: 2026-10-21"
```

Success depends on what the key was granted. Without `read:compliance_org_data`, the server refuses the call with 403 Forbidden. The key travels in the `x-api-key` header, next to `anthropic-version: 2026-10-21`. This command calls Get effective organization settings, part of Anthropic's Compliance API.